The icd10-cm-skill in Anthropic's Claude for Healthcare plugin leaves status, lifestyle and counseling codes off an outpatient claim. It names five groups of ICD-10-CM codes:

- nicotine dependence (F17.x)
- alcohol use (F10.x)
- long-term medication (Z79.x)
- device/stent status (Z95.x)
- counseling (Z71.x)

There is one exception. Such a code may go on the claim if the item is a substantial focus of the visit rather than a passing mention or a routine social-history line.